A script that posts raw HTTP to Claude in Amazon Bedrock (`bedrock-mantle`) can skip signing each request if it holds a bearer token, which AWS calls an Amazon Bedrock API key. The script attaches one of these headers:

```
x-api-key: <token>
```

```
Authorization: Bearer <token>
```

If the same project later moves to Anthropic's client SDK, the delivery method changes. The SDK expects the token in an environment variable, and that variable is `AWS_BEARER_TOKEN_BEDROCK`.